The brand-style skill in Anthropic's Small Business plugin is organized as five steps. Step 1 shows the owner what is set now. Step 2 captures the brand. Step 3 previews the candidate brand before anything is saved. Step 4 asks how outputs should arrive. Step 5 saves the settings, and only with the owner's approval. The skill governs the look and delivery format of the pages and documents the plugin produces.